# Troubleshooting Email Invitations to Claude Artifacts

Email invitations to Claude artifacts are in beta on Pro, Max, Ultra, Team and Enterprise plans. Inviting colleagues from another organization under the same parent organization is in beta on Enterprise only.

**The "Share" menu says the artifact can't be shared by invitation.** Either the artifact connects to other websites, or it has an uploaded file that's still being checked or failed the check.

**You can't tell whether the recipient has a Claude account.** Claude doesn't reveal this. They need an account to accept, and one registered under a different email address is normally fine.

**A colleague in another of your company's organizations isn't suggested as you type.** That's expected. Enter the full work address at a domain your company has verified. If it still fails, ask your admin whether "Email invitations within your parent organization" is on.

**You see "Your organization only allows inviting people with an email address at your company. Check the address, or ask your admin."** Only the parent-organization setting allows invitations, and the address isn't at a verified domain. An accepted address shows the label "Within your parent organization."

**The colleague sees "This invitation isn't available" or "Page not found."** They must be signed in with an email address at a company-verified domain, and signed in to an organization under the same parent. Someone with several organizations or a personal account should switch to the right one first.

**The colleague can't comment, edit, or open a doc or sheet.** Artifacts has to be turned on in their own organization.